Stream Session Thread Events, documented in the Claude API's beta reference for Amazon Bedrock, is a GET endpoint that streams the events of a single thread in a session. Its path names the session through `session_id`, names the thread through `thread_id`, and ends in the segment `stream`:

```
GET /anthropic/v1/sessions/{session_id}/threads/{thread_id}/stream
```

It has a companion, List Session Thread Events, which covers the same thread's events but lists them and uses a path ending in `events`.